**Q: Slack "binding" versus Slack "access scope" events for Claude Code agents: what's the difference?**

A binding is the agent's assignment, and an access scope is extra reach beyond it. The Compliance API activity feed (`GET /v1/compliance/activities`) keeps them in two pairs:

- `ccr_agent_slack_binding_created` records a Claude Code agent being assigned to a Slack channel or workspace as its dedicated agent, and `ccr_agent_slack_binding_deleted` records that assignment being removed.
- `ccr_agent_slack_access_scope_created` records the agent being granted access to read or write in an additional Slack channel beyond the one it is assigned to, and `ccr_agent_slack_access_scope_deleted` records that access being revoked.

To learn when an agent gained a second channel, check the access scope events. To learn when it became the dedicated agent, check the binding events.